**Is there some pattern to which Admin API requests get the stricter treatment, or do I have to memorize them?**

A pattern exists. In a Claude Console organization, these requests are called sensitive actions, and they sort into three groups:

- **People and access:** requests that change who has access, such as inviting someone.
- **Storage and encryption:** requests that change where data is stored or how it's protected, such as creating an external key.
- **Security and monitoring:** requests that affect how the organization is protected or monitored, such as replacing the IP allowlist.

By default, all of them are sent with an access token rather than an API key. The token needs the `org:admin` scope, with one exception: the user profile `data_controls` request takes `user:developer` or `workspace:developer` instead.